**Q: Change is done. Is there a Claude Code command that tests it on the actual running app?**

Yes, run `/verify`. In Claude Code, the `/verify` command checks a finished change against the running app:

```text
/verify
```

It goes together with a related prompting habit. While the work is in progress, asking Claude Code to run, test, compare, or verify in the same prompt as the task makes it iterate instead of stopping after a single attempt. Once the change is finished, `/verify` is the command to use when you want it checked against the application as it runs.